**How can I see which workspaces in my organization send spans to a given Anthropic telemetry destination?**

Look at the read-only `workspaces` block of the `anthropic_beta_telemetry_destination` data source in the Anthropic Terraform provider. It says which of the organization's workspaces the destination covers, and it has three nested attributes: `all`, `exclude` and `include`. Coverage matters because a destination belongs to an organization, and a workspace's spans go to every enabled destination that covers it. This configuration looks up a destination by its `tdst_...` ID and outputs the whole block:

```hcl
data "anthropic_beta_telemetry_destination" "example" {
  destination_id = "tdst_..."
}

output "covered_workspaces" {
  value = data.anthropic_beta_telemetry_destination.example.workspaces
}
```